**The backward-compatible migration path in the email agent demo**

The migration path in the UI State and Components Specification, a design for the email agent demo in `anthropics/claude-agent-sdk-demos`, is backward compatible. Existing actions and listeners continue to work after the system for UI state (persistent data) and components (React views of that data) is introduced. All new features are additive, with no breaking changes. For example, the TypeScript `ActionResult` type gains only an optional `components` field.

```typescript
interface ActionResult {
  success: boolean;
  message: string;
  data?: Record<string, unknown>;
  components?: ComponentInstance[]; // NEW
  suggestedActions?: ActionInstance[];
  refreshInbox?: boolean;
}
```